**Q: How can I tell what a Claude Code plugin will put on my machine before I say yes? Or is checking overkill?**

Checking is worthwhile, because a plugin can run hooks and MCP servers. Read its details pane before you install. In a terminal session, you open the pane by running `/plugin install` with the plugin's name alone, without picking a suggestion:

```text
/plugin install commit-commands
```

The pane shows the plugin's description. It can also show **Will install**, a list of the commands, agents, skills, hooks, and MCP and LSP servers that the plugin adds.

That list isn't always there. A plugin from a local or custom marketplace can show `Components will be discovered at installation` in its place.